**Q: I'd like my Zoom Meeting SDK app to feel interactive, with questions from the audience, quick votes, thumbs-ups, maybe a shared board and documents. What's available for all that?**

Five controllers (feature objects fetched from the meeting service) cover it, and all five are Windows-only. The singleton hierarchy guide in the Zoom plugin (anthropics/knowledge-work-plugins) lists them:

- `IMeetingQAController`, from `GetMeetingQAController()`, provides the webinar Q&A feature.
- `IMeetingPollingController`, from `GetMeetingPollingController()`, handles polls and quizzes.
- `IEmojiReactionController`, from `GetMeetingEmojiReactionController()`, handles emoji reactions.
- `IMeetingWhiteboardController`, from `GetMeetingWhiteboardController()`, provides the collaborative whiteboard.
- `IMeetingDocsController`, from `GetMeetingDocsController()`, handles in-meeting document sharing.